**I've shipped plenty of OAuth integrations and usually treat `state` as a nice-to-have. Can I drop it for Zoom user authorization?**

No. The OAuth guide in the partner-built Zoom plugin, part of Anthropic's knowledge-work-plugins repository, lists the state parameter as required to prevent CSRF attacks. Its example creates the value from 16 random bytes encoded as hex and keeps it in the session before redirecting to Zoom:

```javascript
const state = crypto.randomBytes(16).toString('hex');
req.session.oauthState = state;
```

When Zoom sends the user back, the `/callback` route compares the returned `state` with the stored one and refuses a mismatch with HTTP 403 and the message "Invalid state parameter":

```javascript
const { code, state } = req.query;

if (state !== req.session.oauthState) {
  return res.status(403).send('Invalid state parameter');
}
```